**Q: In my Claude Code mod I load a total from `$.store` at `session.start`, keep it around, and write it back on each button press. With several sessions open, the total sometimes jumps backward. What should I change?**

Stop building the new value from the copy you loaded at `session.start`. Local sessions running your mod share one `$.store`, so that copy goes stale once another session writes. Call `$.store.get` inside the button's callback, right before the write, and compute from what it returns:

```javascript
onPress: async () => {
  const saved = Number((await $.store.get('total')) ?? 0)
  await $.store.set('total', saved + 1)
}
```

This narrows the gap without closing it. If another session's write lands between your `get` and your `set`, that write is still lost.